Two attendees asked a music festival's chat assistant whether re-entry was allowed and got differently worded, partly conflicting replies. The developer had given Claude a friendly persona but none of the festival's actual policies, and had been patching the prompt one complaint at a time.

This is a job for retrieval, the technique Anthropic recommends for tasks that need consistent context, with chatbots and knowledge bases as typical cases. Retrieval grounds Claude's responses in a fixed information set: the application supplies the relevant reference material in the prompt, and Claude answers from it.

For the festival, the developer writes the re-entry, parking and bag rules as knowledge base entries, includes them in the prompt, and instructs Claude to check the knowledge base first when helping attendees. Each reply then draws on the same policy text.